**Finding messages from inside an action**

An action in Anthropic's Email Agent Demo can locate mail in several ways. It can list the inbox with `getInbox`, passing options like `limit` and `includeRead`. It can search with `searchEmails`, or hand a Gmail query string to `searchWithGmailQuery`. When IDs are already known, `getEmailsByIds` fetches several messages and `getEmailById` fetches one.

```typescript
const results = await context.emailAPI.searchWithGmailQuery("from:sender after:2024/01/01");
const email = await context.emailAPI.getEmailById("email-id");
```

All five methods are reached through `context.emailAPI`, a member of the `ActionContext` object given to each action's handler.